**Q: I'm new to building MCP servers for Claude Code. When does it make sense to use `anthropic/maxResultSizeChars`, and what happens if I skip it?**

Use it on tools whose output is big by nature and is actually needed, for example one that returns a database schema or a complete file tree. `anthropic/maxResultSizeChars` is an annotation in the `_meta` field of a tool's `tools/list` entry that raises how many characters that tool may return, up to 500,000.

If you leave it off, Claude Code applies its default threshold of 50,000 characters. A successful result longer than that gets saved to disk, and the conversation holds a reference to the file in place of the content. Claude then has to read the file to see the output.